**Unfamiliar check titles and finding the policy maintainer**

When the status text beside the **Claude Approvals** check on a GitHub pull request is unfamiliar, both the cause and what to do next are written in that check's summary. Some situations call for talking to whoever maintains the approval policy. That person can be identified by looking on the default branch for who made the latest change to the Claude Approvals policy file, `.claude/approvals.yml`.